Halfway through planning upgrades, a developer at a surf-school booking site realizes that a debug bundle he emailed to an outside vendor contained the token for Claude's link to the lesson calendar. The link is an early version marked **Beta**, due for replacement soon, so he considers letting the upgrade take care of it.

The order should be the reverse. When a credential of a Claude Enterprise MCP tunnel leaks, responding to the leak comes before anything else. A tunnel's credentials are its connect token, server certificate and certificate authority (CA). The priority holds even on a research preview tunnel, which is what a **Beta** badge on the tunnel's page in claude.ai indicates.

He therefore pauses the plan and works through the leak response first. Reading the guidance on upgrading from research preview, setting expiry reminders and checking certificate renewal all wait until that is done.